An insurer's engineer is documenting where data from a claims-drafting tool ends up. The organization is setting up Enterprise Frontier Safeguards zero data retention (EFS ZDR, in beta). Seeing "not stored" in the Claude API feature eligibility tables, he writes that no copy exists anywhere, on any platform, starting today.

Three corrections are needed. First, under EFS ZDR "not stored" means not stored by Anthropic. Sealed Safety Data goes to the organization's own storage, so that storage belongs in his data map.

Second, for EFS ZDR the tables cover `api.anthropic.com` only, so their ratings shouldn't be carried over to other ways of reaching Claude.

Third, EFS ZDR applies once the organization's setup takes effect. He should look up how long EFS changes take and date the coverage from when the setup is in effect.